At the daily stand-up, an engineering manager wants to see each person's cards in a separate horizontal band, including the work nobody has picked up. The board view in the Canopy build plan covers this. The plan, `prompts/canopy/BUILD_PLAN.md` in Anthropic's archived repository anthropics/riv2025-long-horizon-coding-agent-demo, specifies a JIRA-like app.

Its board header has a swimlane toggle with None, Assignee and Epic. Swimlanes are horizontal groupings of cards, each headed by a user name or epic name and showing an issue count. Each one collapses or expands individually, and an "Unassigned" or "No Epic" section catches the rest. Choosing Assignee gives the manager her view. The header also offers an active sprint selector when there are multiple sprints, a filter dropdown (Assignee, Type, Priority, Label), board settings behind a gear icon, and a fullscreen toggle.